Claude tells Jamal, a DevOps contractor setting up a client's Slack workspace, that its AWS request was refused. He has no idea whether the fault lies in the Claude console or in IAM.

For a Claude Tag AWS role connection, CloudTrail usually shows why. Jamal looks in the US East (N. Virginia) region or a multi-region trail for an `AssumeRoleWithWebIdentity` event, allowing a few minutes.

If no sign-in event exists at all, Claude didn't sign in to AWS. He should check that the requested host is in the connection's **Allowed hosts** and that no allowed domain takes priority.

If the sign-in shows an invalid-token or provider error, the usual cause is that the IAM identity provider's URL doesn't exactly match the issuer, `https://identity.anthropic.com/agents`. The `/agents` path matters: a provider created with the bare hostname or any other path makes every sign-in fail.